**I've heard World Wide Technology tests Claude on its own operations before recommending it to clients. Is that right?**

Yes. Anthropic's case study of World Wide Technology (WWT) says the company runs as its own "customer zero" for Claude, meaning WWT proves each use on its own business before bringing that experience to the organizations it serves. WWT builds infrastructure for Fortune 100 companies, hyperscalers and major telecom carriers, and much of it is configured in WWT's integration centers before it ships. Each project begins earlier than that, with a deal WWT has to win, and Claude helps WWT's teams prepare the quotes and research behind those deals.